A parking-permit helpdesk bot runs in a container, and its maintainer wants to know which configuration files stand between it and version 1.x of the `anthropic` Python SDK. Two groups of search strings reveal them.

The first group finds a Python 3.9 floor, which matters because 1.x requires Python 3.10 or newer. Look for `requires-python`, `python_requires`, `python-version`, `py39` and `3.9` in manifests, CI config, `tox.ini`, `noxfile.py`, `.python-version` and `Dockerfile`. Raising the floor is the project owner's decision; on 3.9, `pip` keeps resolving the last 0.x release.

The second group finds the dependency pins to change: `anthropic` entries in manifests and lockfiles, plus `httpx-aiohttp` and `httpx_aiohttp`.

```bash
rg -n -F "3.9" Dockerfile tox.ini
rg -n -F "httpx-aiohttp" pyproject.toml
```

When `httpx-aiohttp` is pinned only so that `DefaultAioHttpClient()` works, it is removed, because the aiohttp transport ships inside the 1.x SDK.